Starting a process with minimal access and then deliberately granting only what is needed is what "secure-by-default" means in one sandboxing tool's design. The starting point is restrictive, and each opening has to be made explicitly by the user. This philosophy, shaped for common developer use cases, is the one that Anthropic Sandbox Runtime (`srt`) follows when it confines agents, local MCP servers, bash commands and other processes.